# The Parts of a Claude Code Agent Team

Agent teams are an experimental Claude Code feature in which several Claude Code instances work together. They are disabled by default and are enabled by setting `CLAUDE_CODE_EXPERIMENTAL_AGENT_TEAMS=1` in settings.json or the environment.

A team has four components. The **team lead** is the main session, which spawns the others and coordinates the work. **Teammates** are separate Claude Code instances, each handling assigned tasks. The **task list** is a shared set of work items for agents that have the Task tools, and the **mailbox** carries messages between agents.

These components are backed by local files. The team's name comes from the session: `session-` followed by the first eight characters of the session ID. Three paths use that name:

```text
~/.claude/teams/{team-name}/config.json
~/.claude/teams/{team-name}/inboxes/{agent-name}.json
~/.claude/tasks/{team-name}/
```

The first path is the team config. Its `members` array lists every member's name and agent ID, and teammates can read it to learn who else is on the team. The lead's entry always has the agent type `team-lead`. A teammate's entry records the type that the lead named at spawn time, either a built-in type or a subagent definition, and the field is absent when no type was named.

The second path is one agent's mailbox. Claude Code validates each entry when it reads the file, reports and removes any entry that doesn't match the message format, and still delivers the valid ones. A message counts as sent only after the write to the recipient's file succeeds. If the write fails, the sender gets an error and nothing is sent.

The directories have different lifetimes. A normal exit of the lead's session removes the team config directory. The task list directory stays on disk afterward, and the `cleanupPeriodDays` setting controls how long Claude Code keeps it.